**Any numbers on whether a persistence prompt helps Claude Fable 5.2, and what it costs?**

Yes. Anthropic replayed recorded sessions from an agentic coding product at `medium` effort, using a version of its "Finishing work" text, a system prompt section that tells the model not to stop while requested work remains. The number of sessions ending with unfinished work that could have been continued fell by roughly half. The cost was about 30 percent more output tokens.

The gain depended on the type of ending. Most endings in which Claude Fable 5.2 asked permission or offered to continue went away. Endings in which it listed the remaining work and then stopped were not removed, so you may still see those.